**`.claude/settings.local.json` and output styles in Claude Code**

`.claude/settings.local.json` is the local settings file, and it is where Claude Code saves output styles. Not every session loads this file. In a session that doesn't, Claude Code shows a command-line error that names the file and explains the mismatch:

```
Output styles are saved to local settings (.claude/settings.local.json), which this session doesn't load
```